Participants in Anthropic's Deal Desk workshop on Claude Managed Agents fill in API route handlers that start out as TODO stubs, and when they get stuck they can consult a completed copy. That copy is a Next.js app matching `starter/`, except that every handler under `app/api/` is already written. In the anthropics/cwc-workshops repository, this finished reference is the `solution/` directory inside `production-ready-agent`.